**Reference card: one Claude token count, three spellings**

The Claude API counts tokens through its `count_tokens` endpoint. Python, TypeScript and the `ant` command-line tool each supply a model ID and the message content to count, and each reads the answer from `input_tokens`. The names differ by environment.

| | Operation | Model | Content | Result |
|---|---|---|---|---|
| Python SDK | `client.messages.count_tokens` | `model` | `messages` | `.input_tokens` |
| TypeScript SDK | `client.messages.countTokens` | `model` | `messages` | `.input_tokens` |
| `ant` CLI | `ant messages count-tokens` | `--model` | `--message` | `--transform input_tokens -r` |

**Spelling.** Python joins the words with an underscore, TypeScript uses camel case and the CLI uses a hyphen. In TypeScript the method name is camel case while the result field keeps its underscore.

**SDK requests.** `messages` is a list, and a single user message such as `{"role": "user", "content": text}` suffices for counting a string. The TypeScript call is awaited:

```typescript
await client.messages.countTokens({model, messages})
```

**Shell requests.** The CLI flag is singular, `--message`. To count a file, write its path in the content with `@` in front:

```sh
ant messages count-tokens --model claude-opus-5-6 \
  --message '{role: user, content: "@./CLAUDE.md"}' \
  --transform input_tokens -r
```

In that command, `"@./CLAUDE.md"` refers to the file `CLAUDE.md` in the current directory, and the last line selects the `input_tokens` value.

**In every environment.** The examples use `claude-opus-5-6`. Because counts depend on the model, substitute the ID of whichever Claude model will handle inference.